**Q: Which Anthropic bot collects training data, and what does blocking it actually do?**

That is ClaudeBot. It collects web content that could potentially contribute to training Anthropic's generative AI models, with the aim of making those models more useful and safer.

Restricting ClaudeBot's access sends Anthropic a signal that your site's future materials should be left out of its AI model training datasets. The word "future" matters here, because the signal concerns your site's materials going forward. ClaudeBot is one of three Anthropic robots, and the other two, Claude-User and Claude-SearchBot, serve user requests and search. If training is your only concern, ClaudeBot is the name to put in your robots.txt rule.